If Claude Code announces in an interactive session that idle check-ins are paused until another prompt is sent, it has reached its limit of three self-started reviews of background work for the active goal. The limit counts the turns started between the user's prompts, and the notice comes in the third one. Sending a prompt ends the pause. This cap on `/goal` idle check-ins applies from Claude Code v2.1.246; earlier versions that had the feature left them uncapped.